A QA team has a bot that clicks through a desktop accounting program to check each nightly build. It ran on Claude Haiku 4.5. After the team switched to Claude Haiku 5.5 (`claude-haiku-5-5`), the bot fails with a 400 error before it moves the mouse. One copy runs on the Claude API and another on Amazon Bedrock.

The cause is the version of the computer use tool in the request. On Claude Haiku 5.5, `computer_20250124` returns a 400 error, and the replacement depends on the platform:

| Platform | Use with Claude Haiku 5.5 |
| --- | --- |
| Claude API | `computer_toolset_20260801` toolset |
| Google Cloud | `computer_toolset_20260801` toolset |
| Amazon Bedrock | `computer_20251124` |

The two copies therefore need different values: `computer_toolset_20260801` for the Claude API bot and `computer_20251124` for the Bedrock bot.